# Code review: a task budget treated as a spending cutoff

A pull request adds this Python SDK fragment to a Messages API call for Claude Sonnet 5.6, and proposes copying the setting into the team's agent on Claude Managed Agents.

```python
# The API cuts the run off at 64,000 tokens.
output_config = {"task_budget": {"type": "tokens", "total": 64000}}
```

**Comment 1: the code comment is wrong.** The placement is right, since a task budget belongs at `output_config.task_budget`. A task budget, however, is an advisory token allowance for the agentic loop of thinking, tool calls, tool results and output. Reaching 64,000 tokens does not make the API end the run. For an enforced per-request limit, rely on `max_tokens`.

**Comment 2: confirm the beta opt-in.** The diff shows no header, and the call should go through `client.beta.messages.stream` with this argument:

```python
betas=["task-budgets-2026-03-13"]
```

A beta header unlocks experimental features and new model capabilities that have not yet joined the standard Claude API, and task budgets are one such feature.

**Comment 3: drop the Managed Agents change.** Claude Managed Agents does not offer task budgets. That agent should use session budgets, the feature for capping spend there.

**Comment 4: the model choice is portable.** Claude Sonnet 5.6 is one of six models, with Claude Opus 5.5, Claude Opus 5, Claude Opus 4.8, Claude Sonnet 5.5 and Claude Haiku 5.5, that support task budgets on the Claude API, Claude Platform on AWS, Claude Models on Google Cloud and both Microsoft Foundry hosting options.